Running, idle, rescheduled and terminated are the four statuses that Claude Managed Agents (beta) reports, once for the session and once for its threads. An automatic retry after a transient error shows up as `session.status_rescheduled` or `session.thread_status_rescheduled`. Waiting for input shows up as `session.status_idle` or `session.thread_status_idle`, each with a `stop_reason` (`stopReason` in Java and PHP, `StopReason` in C# and Go). The other pairs are `session.status_running` with `session.thread_status_running`, and `session.status_terminated` with `session.thread_status_terminated`.